A solo developer building a booking app needs it to talk to an outside calendar service. She knows what the connection should do, but she does not want to hand-write the login handling and the code for every failed request.

Anthropic's article "How to integrate APIs seamlessly" (October 27, 2025) points her to Claude Code, an agentic terminal tool that works inside her development environment. According to the article, she can describe the integration she is trying to build, and Claude Code generates clients (the code that calls the API) with proper error handling and production-ready authentication flows.

She installs it and launches it in her project:

```
npm install -g @anthropic-ai/claude-code
claude
```

Then she types a description. One example prompt from the article fits her case: "Build OAuth2 flow for Google Calendar with automatic token refresh".